If a Claude workspace is given 12,000,000 input tokens per minute while its organization's limit is 10,000,000, the workspace is held to 10,000,000. The higher override is stored without rejection, yet the Rate Limits API enforces the lower of the two values for that limiter type. Automation can catch such a mismatch in the Set Workspace Rate Limits response, where the organization's figure appears in the `org_limit` field.